An engineering manager, Tomás, would like his team to tag a Claude agent in Linear issues and get answers as comments. He asks why his developer plans to run a small server, when it seems simpler to point one service straight at the other.

The setup guide for the Linear × Claude Managed Agents quickstart (anthropics/claude-quickstarts) says this middle server, called the bridge, is mandatory today. Linear's Agent Platform and Anthropic's Managed Agents share neither a wire format nor credentials, so something must translate between them while holding both sets of keys. The bridge does so in both directions. On the way in, it turns a Linear @mention into a `user.message` for the agent. On the way out, it turns the agent's session going idle into a Linear comment.